Halfway through a drafting session in Claude, a junior associate realizes that he would like expert guidance on the document. He would rather not leave the conversation to hunt for it, and he wants to read any instructions before trusting them.

The Lawve AI plugin from the Claude marketplace covers both wishes. It gives access to a catalog of legal AI skills, each one a set of instructions for a specific legal workflow, and the catalog is searched from inside Claude. There are two steps. First, he searches the catalog to find the skill that fits his task, which here is legal drafting, one of the workflows that the listing names. Second, he previews that skill's practitioner-authored instructions. The preview shows him what the skill's author wrote, so he can judge for himself whether it suits his document.